**I've been pasting agent and environment IDs into my start script by hand. Is there a cleaner way?**

If you sync those resources with `ant apply`, read the IDs from `claude-lock.json`, the file in which the `ant` CLI tracks what it manages. Each key under `resources` is a file path, written as the `ant apply` plan prints it. Pass the IDs to `ant beta:sessions create` through `--agent` and `--environment-id`, and name the Managed Agents session with `--title`:

```sh
AGENT_ID=$(jq -r '.resources["./agents/summarizer.md"].id' claude-lock.json)
ENV_ID=$(jq -r '.resources["./environments/cloud.yaml"].id' claude-lock.json)
SID=$(ant beta:sessions create --agent "$AGENT_ID" --environment-id "$ENV_ID" --title "Task" --transform id -r)
```

The trailing `--transform id -r` cuts the response down to the bare session ID, which ends up in `$SID` for later commands.